Keeping prompt cache hits while the available tool set changes is possible on Claude Opus 5.6. Editing the `tools` field after thinking blocks exist fails the model's prefix check and, by default, returns a "bound to a different conversation" 400 error. The append-only alternative leaves `tools` alone, declares the added or removed tools in a system message, and sends the beta header that belongs to the developer's platform. This method of changing tools through a system message is in beta.